**Mixing cache lifetimes in a single Claude API call: allowed? Any gotchas?**

Allowed, with one ordering constraint. TTL is the lifetime of a cache entry, and entries with the longer TTL must come before those with the shorter one. In practice a 1-hour `cache_control` breakpoint has to appear ahead of any 5-minute breakpoints. This `system` value follows the rule, since the second block uses the 5-minute default:

```json
"system": [
  {
    "type": "text",
    "text": "Product catalog...",
    "cache_control": {"type": "ephemeral", "ttl": "1h"}
  },
  {
    "type": "text",
    "text": "Current promotions...",
    "cache_control": {"type": "ephemeral"}
  }
]
```

Swapping the two lifetimes, so that the 5-minute entry precedes the 1-hour entry, would break the constraint.